**Q: Can Claude attach a PDF to a Gmail draft or put it in Google Drive? How big can it be? We're on Claude Desktop on 3P.**

It can in Claude Desktop 20.10192.0 or later, provided Google's Gmail or Drive server is in `managedMcpServers` (your administrator-deployed MCP connectors) and the managed key `mcpFileUploadsEnabled` is `true`.

- **Gmail server:** Claude attaches files to emails and drafts, up to 10 MB per file and 23 MB per email.
- **Drive server:** Claude uploads files of up to about 7 MB each.

If the key is already `true`, Claude gains this ability as soon as a device updates. The key is off by default and doesn't work in a HIPAA-ready organization on the Enterprise Admin Console or in Code sessions on an SSH host. Code sessions in WSL need 20.24353.0 or later.